**When a skill's quality depends on seeing examples**

For certain skills, good output hinges on having examples to look at. The recommended remedy is to write pairs into the skill: an input, followed by the output it should yield. A commit-message skill, for instance, can pair a plain description of a change with the finished message. Anthropic's anthropics/financial-services repository names this technique the Examples Pattern, in the `output-patterns.md` reference that accompanies its skill-creator skill.